**Q: One of our engineers is an MCP maintainer and is about to change jobs. How do we nominate a replacement for our company's seat?**

Your company doesn't hold a seat, so there is nothing to refill. In the Model Context Protocol project, membership in technical governance is for individuals, not companies. No seats are reserved for particular companies, and the membership is tied to the person, not to whoever employs them. Your engineer's maintainer role is associated with them as an individual.

What the project does expect of every maintainer is a strong bias towards MCP's design philosophy. If another colleague wants to become a maintainer, the requirements and advancement process for each role are defined in the project's Contributor Ladder.